**Two things I want from Claude in PowerPoint: bring in information that lives outside my deck, and repeat the same kind of task the same way each time. Is either possible?**

Both are, through two different features of the Claude for PowerPoint add-in. Connectors cover the first need: they pull external context into your deck. Skills cover the second: a Skill is a reusable task recipe that Claude applies. So if the missing piece is outside information, look at connectors, and if it's a repeatable procedure, look at Skills. The "Connectors and Skills" guide has the details on both.